Three people at a small museum review every social post before it appears: the educator checks the history, the designer checks the tone, and the manager signs off. The manager wants to leave feedback, answer colleagues and close settled points without leaving her conversation with Claude.

The team keeps its drafts in Typefully, a social media scheduler listed on Claude's marketplace, and the integration supports this kind of teamwork. Among the things the listing says a user can ask Claude to do is "Collaborate with your team: add, reply to, and resolve comments on drafts." So the manager can ask Claude to add a comment on the exhibition draft, reply to the educator's note about a date, and resolve the discussion about tone once everyone agrees.